**`--workspace-id` is the wrong flag on Anthropic-managed Google Cloud**

`--workspace-id` causes the `ant` CLI to send a header that Claude Models on Google Cloud (Anthropic managed) refuses, so the flag is left out on that platform. The variable `ANTHROPIC_WORKSPACE_ID` sends that header as well and has to be unset. The workspace still needs to be named, through the platform's own settings: `--google-cloud-workspace-id` or `ANTHROPIC_GOOGLE_CLOUD_WORKSPACE_ID`.

```bash
unset ANTHROPIC_WORKSPACE_ID
export ANTHROPIC_GOOGLE_CLOUD_WORKSPACE_ID=wrkspc_...
```